**Q: What does the DMCA actually make you swear to when you send a takedown notice?**

The takedown skill in the ip-legal plugin of Anthropic's GitHub repository anthropics/claude-for-legal quotes 17 U.S.C. §512(c)(3)(A)(vi) on this point. That provision requires a takedown notice to include "a statement that the information in the notification is accurate, and under penalty of perjury, that the complaining party is authorized to act on behalf of the owner of an exclusive right that is allegedly infringed." The skill calls this the perjury statement. It comes up in Step 5 of send mode (`/ip-legal:takedown --send`), the mode that drafts a §512(c)(3) notice, under the heading of accuracy and agent authority, just before the notice is drafted.